**I'm a first-year analyst and a colleague mentioned a Claude plugin with an agent that starts a pitch for you. What do I have to give it, and do I gather the comps myself?**

Your colleague likely means pitch-agent, a component of the Pitch Agent plugin on the Claude marketplace. The listing describes it as an "End-to-end investment banking pitch agent." It takes two inputs: a target company and a strategic situation. The listing's own example of a situation is "exploring strategic alternatives". Given those two things, the agent autonomously pulls comps (comparable companies) and precedents (precedent transactions) from market data, according to the listing, so that gathering step is described as the agent's work.